**pytest tools named in the anthropic-sdk-python CLAUDE.md**

`monkeypatch.setenv`, `pytest.mark.parametrize` and `pytest.mark.skipif` are the three pytest tools that CLAUDE.md lists for tests in the anthropic-sdk-python repository. That file gives context to contributors, human or AI, who work on the Anthropic SDK for Python. Its guidance on how to test includes the instruction "Use pytest tools", followed by these names:

```text
monkeypatch.setenv
pytest.mark.parametrize
pytest.mark.skipif
```